**Q: Our org blocks developers from creating API keys, so I figured I can't use my Console account with Claude Code at all. True?**

Not with Claude Code v2.1.242 or later. Those versions can sign in to a Claude Console account without creating an API key, even when your organization doesn't let developers create keys.

First unset the `ANTHROPIC_API_KEY` environment variable, for example in Bash or Zsh:

```bash
unset ANTHROPIC_API_KEY
```

Then choose the Anthropic Console account at the `/login` prompt. Claude Code asks how you want to sign in, and you pick **Sign in with your Console account**. The option is hidden in some cases, such as when you run against a cloud provider or a settings file sets `forceLoginOrgUUID`. An organization can also turn off sign-ins without an API key.